# Briefing: reading storage bucket settings through the Claude API

The Claude API's beta Organization endpoints expose storage buckets in two separate places, each with its own path and identifier.

**External Storage** is addressed under `/v1/organizations/external_storage`. An entry comes from Create External Storage, `POST /v1/organizations/external_storage`, which registers a bucket in the organization's own cloud account. The entry is saved as `pending_configuration`, and it is verified when it is activated. Two read calls cover these entries:

```
GET /v1/organizations/external_storage
GET /v1/organizations/external_storage/{external_storage_id}
```

The first lists the organization's External Storage with the newest entries at the front. The second gets one External Storage in the organization, identified by `external_storage_id`.

**Google-managed project data controls** are addressed by a Google Cloud project number rather than a storage ID:

```
GET /v1/organizations/providers/google/projects/{project_number}/data_controls
```

This endpoint, named Get Google-Managed Project Data Controls, concerns Claude on Google Cloud's Agent Platform. For the given Google Cloud project, it returns the encryption keys and the storage buckets, together with the status of each region.

The choice of call follows from the question being asked. Someone who wants to see the buckets that the organization has registered, most recent first, lists External Storage. Someone who wants one Google Cloud project's keys and buckets for Claude on Agent Platform, with status region by region, reads that project's `data_controls` path.